To get extended thinking from a Claude model older than the 4.6 generation, a PHP application supplies a fixed number of tokens for the model to think with. That number N can be no smaller than 1024 and has to stay strictly below the request's `maxTokens`, so a value equal to `maxTokens` is outside the allowed range. The Anthropic PHP SDK expresses this budget as `budgetTokens`:

```php
thinking: ['type' => 'enabled', 'budgetTokens' => N],
```